# Edit the egress allowlist in Claude Desktop's in-app configuration window

This procedure applies to Claude Desktop on third-party (3P). The field **Allowed egress hosts** edits the egress allowlist, the key `allowedEgressHosts`.

## Add or remove a host

1. Open the in-app configuration window and go to **Capabilities**.
2. Edit **Allowed egress hosts**.
3. Click **Apply Changes**.
4. Click **Save & Restart**.

Consider every consumer of the list before you add an entry. You might add a host so that a page previewed in a Code session can load its scripts, fonts, or data from it, and that same entry makes the host reachable from the agent's shell.

## Empty the list

Delete the hosts until none is left. The key then holds an empty list, which the window labels **None, except plugins’ hosts**. Versions before Claude Desktop 19.9903.0 label it **Allow none**. An empty list permits no host, with one exception: a plugin can add a command-line tool to the sandbox of Claude's virtual machine, and the hosts that the plugin declares for that tool stay allowed.

## Unset the key

Deleting the last host doesn't unset the key. Once the list is empty, select **Not set** to return to an unset key.

Choose between the two states on purpose, because in Code sessions an unset `allowedEgressHosts` can behave differently from an empty list (`[]`). Neither state restricts shell commands on a device where Claude Code's sandbox doesn't run, Windows for example.